**Q: My wait timed out, I told Claude there was no news, and another `wait` call came back. Shouldn't the time limit have ended this?**

The limit is narrower than that. For async tools on the Claude Messages API, the time limit (the smaller of `timeout_seconds` and `max_wait_seconds`) covers a single wait. It doesn't cap how long the slow tool call stays running, and Claude can call `wait` again after you answer. The API measures no timeout of its own and reads a call's state only from the conversation, so tracking running calls is your application's job. When you decide that a job will never finish, give up on it by ending that async call early from your application.